Any OpenID Connect issuer can act as the identity provider for a product's back end in Claude Platform OAuth (beta). The provider issues a token, and the back end can use that token to authenticate the requests it sends to `auth.claude.com`, the host where customers approve apps and where one-time codes are exchanged. The mechanism that makes this possible is Workload Identity Federation.